**Scope of SEP-1613**

SEP-1613, created on 2025-10-06, makes JSON Schema 2020-12 the default dialect for schemas embedded in Model Context Protocol (MCP) messages. Its scope covers three things: the `inputSchema` and `outputSchema` fields in the `tools/list` response, the elicitation `requestedSchema` field (which the proposal lists under the `prompts/elicit` request), and future MCP features that embed JSON Schema definitions. The proposal records the design as accepted, so the current MCP specification is the authority on present requirements.